A display name for a rate limit's group arrived in the Anthropic Go SDK on 2026-09-18: release 1.74.0 introduced `group`, which carries `display_name`, and marked `group_type` as deprecated. For workspace rate limits, two more names appeared in release 1.76.0 on 2026-09-28, namely `source` and `include_inherited`.